Because a SaaS vendor's list of subprocessors shifts during a subscription, a reviewer needs to know what the customer can see and do about it. Claude asks whether today's list is published, supplied on request or unavailable, whether changes come with advance notice or none, and whether the customer's right to object is blocking, notice-and-terminate, notice-only or absent. Anthropic's saas-msa-review skill, from the commercial-legal plugin in claude-for-legal, puts this data protection issue in its SaaS overlay for that reason.